A small business owner might tell Claude "will I have enough to pay the crew" or "I need to run payroll but money is tight." Shorter versions include "payroll is due Friday," "can I make payroll" and simply "plan payroll." All five phrases express a worry about payroll, and all five are listed as triggers for the same skill in Anthropic's Small Business plugin. That skill is plan-payroll, kept in the anthropics/knowledge-work-plugins repository on GitHub.